On Claude Platform on AWS, List Files (`GET /v1/files`, beta Files API) is served at `https://aws-external-anthropic.$AWS_REGION.api.aws/v1/files`. The curl call uses `--aws-sigv4` with the region and the name `aws-external-anthropic`, passes the AWS access key ID and secret through `--user`, and adds headers for the API version, the session token and the workspace ID.

```bash
curl https://aws-external-anthropic.$AWS_REGION.api.aws/v1/files \
    -H 'anthropic-version: 2026-10-21' \
    --aws-sigv4 "aws:amz:$AWS_REGION:aws-external-anthropic" \
    --user "$AWS_ACCESS_KEY_ID:$AWS_SECRET_ACCESS_KEY" \
    -H "x-amz-security-token: $AWS_SESSION_TOKEN" \
    -H "anthropic-workspace-id: $ANTHROPIC_AWS_WORKSPACE_ID"
```